**Experiment plan: single pass or meta-summary for a lease that already fits?**

**Question.** Our leases fit within Claude's context window, so one request to Claude Opus 5.6 (`claude-opus-5-6`) can summarize each. Meta-summarization, which summarizes chunks separately and then merges the results, is not strictly necessary here. It is essential only once a document exceeds the window or several related documents are summarized together. Still, it often captures important details that a single summary misses, so we will test it.

**Arm A.** One summary of the full text.

**Arm B.** Chunk summaries merged by a final request. Its system prompt is "You are a legal expert that summarizes notes on one document." The user prompt wraps the joined summaries in `<chunked_summaries>` tags and lists the details to extract. It asks for bullets nested in an XML header per topic, such as `<parties involved>`, with "Not specified" for anything not explicitly stated and no preamble.

**Evaluation.** We define success criteria first and build an empirical evaluation on them, mixing quantitative and qualitative methods in a systematic way. The available metrics include ROUGE, BLEU, contextual embedding similarity, LLM-based grading and human evaluation. Two of them lead:

- *Contextual embedding similarity.* We create embeddings (vector representations) of each generated summary and its reference, then compute their similarity. Cosine similarity is the common choice. The two arms may word things differently, and a higher score shows that the reference's meaning and context were captured regardless of exact wording.
- *LLM-based grading.* Claude scores each summary against a rubric tailored to leases, covering accuracy, completeness and coherence. Completeness bears most directly on our question.

**Use of results.** The scores decide which arm we keep and guide prompt optimization before production.